The Claude Fable 5.2 comparisons with Claude Opus 5.5 and Claude Fable 5.1 on Anthropic's SWE-bench Pro subset share a problem set of 463 but differ in grading setup. Fable 5.2 was graded in containers with no network access, whereas the other two models were graded with network access. The Opus 5.5 numbers are not new runs: they are the existing ones recounted over the 463 problems, two each at `medium` and `high` effort and one at `xhigh`.